**Files in self-hosted sandboxes for Claude Managed Agents**

Claude Managed Agents (beta, header `managed-agents-2026-04-01`) can run an agent's tools in a self-hosted sandbox, which is compute that you operate yourself. In the sandbox-per-session pattern, each session gets a fresh sandbox. You can launch it from a spawn script, which the `ant` CLI calls after it claims work, or from your own code built on an SDK poller.

Anthropic does not mount files or GitHub repositories into these sandboxes. If a session depends on a dataset or on a particular revision of a repository, your code is responsible for putting that content in place.

The job divides into three stages:

1. **Describe the files.** Put references to them in the session's `metadata` field, which the C# and Go SDKs spell `Metadata`. An S3 path and a commit SHA are both suitable references.
2. **Read the description.** In the spawn script or `--on-work` handler, retrieve the session and read its `metadata`.
3. **Deliver the files.** Copy them into the working directory before any tool runs.

The second stage needs its own API request because of what a work item holds. A work item is the unit that gets claimed from the environment's work queue, and it includes the session ID while leaving out the session's metadata. The handler therefore learns which session it is serving from the work item, and learns which files that session needs from the session itself.

Consider a session that should analyze one CSV file. Its creator records `s3://my-bucket/data.csv` in `metadata`. The spawn script later looks the session up, finds that path, and downloads the object into the working directory ahead of the first tool call.